"Is our workspace attached to that telemetry target or not?" A research team lead sends this question to Leila, the developer who maintains her university lab's admin scripts. Leila has the target's ID but no record of what was attached to it.

The workspaces of a telemetry destination can be listed with a beta method in the Anthropic TypeScript SDK. It lives on the `workspaces` subresource and takes the destination ID as its first argument:

```ts
const workspaces =
  await client.beta.organization.telemetryDestinations.workspaces.list(
    destinationID,
    { ...params },
  );
```

Behind the call is GET /v1/organizations/telemetry_destinations/{destination_id}/workspaces, and the result is a `BetaTelemetryDestinationWorkspacesPageCursor`. The `params` object carries the request parameters. Leila looks through the result for the team's workspace and replies to the lead.